An IT administrator connects from the Code tab of Claude Desktop to a Windows server over SSH. She wants to run a quick command there, but the built-in command line she uses in local work isn't offered.

The integrated terminal, which runs commands alongside a Claude Code session, is available in local sessions and SSH sessions. It can still be unavailable in two cases: some WSL sessions, and some SSH sessions where the remote machine runs Windows. Her setup matches the second case.

She has two ways forward. One is to ask Claude in the chat to run the commands for her. The other is to open her own terminal and use `ssh` to reach the server. Neither exception covers every session of its kind, so other WSL or Windows SSH sessions may have the terminal.